`allowed_inference_geos: ["us"]` and `default_inference_geo: "us"` are the values that Claude Platform applied automatically to workspaces of organizations that had used the legacy opt-out from global routing. The first permits only US inference, and the second makes US inference the fallback when a request names no geo. API requests made with the workspace's keys keep running on US-based infrastructure, with no code change or other action required. Pricing for legacy models was unaffected by the migration.